Calico enforces network policy on the Azure Kubernetes Service (AKS) cluster behind an event-ticketing site. Its developers want agents to crunch seating data there, ideally with no internet access.

Self-hosted Claude Managed Agents runs on AKS with `platform` set to `aks`. It needs a node pool with Pod Sandboxing, labeled `cma.anthropic.com/sandbox-node=true` and tainted `cma.anthropic.com/sandbox-node=true:NoSchedule`. The cluster's network policy engine (`cilium`, `calico`, or `azure`) goes in `aks.networkPolicy`.

The engine limits the egress mode, the setting for what sandboxes can reach. On AKS, `closed` and `gateway` need `cilium`, LocalDNS (a per-node DNS proxy) turned off, and extra setup from the documentation in the release archive. On Calico, this team keeps `publicInternet`:

```yaml
platform: aks
aks:
  networkPolicy: calico
egress:
  mode: publicInternet
```

Test the chart on the cluster before agents do real work on it.